For each predicate device it studies, the 510(k) Research Track of the clinical-trial-protocol skill (anthropics/healthcare on GitHub) gives Claude a fixed list of items to extract. A predicate is an already cleared device found in the FDA 510(k) Database. The list covers the K-number, device name, manufacturer, clearance date, indications for use, and technological characteristics, which are design, materials and mechanism. Claude also notes whether clinical data was required, its type and its sample size, along with the testing performed: bench, animal or human studies.